Before a Claude Enterprise organization tags claude.ai projects from its own systems, someone has to define the category that reports will group by, such as cost code. That job belongs to an organization owner, who does it in claude.ai. The category is called a tag key, and creating one is how an organization starts with the Admin API for project tags, in beta for eligible Claude Enterprise organizations since Dec 10, 2026.